**I'm new to this. I connected the MCP Inspector to two different servers and the tabs didn't look the same. Is something broken?**

Not necessarily, since the two connections may be in different protocol eras. The MCP Inspector, the reference tool for testing Model Context Protocol servers, operates in two eras: legacy and modern, where modern means 2026-07-28. Every tab changes between those two eras, so a legacy connection and a modern one are expected to differ. The era is a matter of negotiation on the connection, and that negotiation lives in the Inspector's shared core. As a result, the web client, the CLI (`--cli`), and the TUI (`--tui`) all negotiate legacy versus modern in the same way.